A DevOps engineer named Tomás has been handed a list of rules from the security team describing which scanner warnings to ignore. His job is to get the pull request workflow to follow them, and he needs to know where the rules go.

For the Claude Code Security Reviewer Action (repository anthropics/claude-code-security-review), setup takes two steps. First, Tomás creates a text file containing the custom false positive filtering instructions, meaning the criteria for dropping findings that are not real vulnerabilities. The documentation's example path is `.github/false-positive-filtering.txt`. Second, he references that file in the workflow, under `with:`:

```yaml
- uses: anthropics/claude-code-security-review@main
  with:
    false-positive-filtering-instructions: .github/false-positive-filtering.txt
```

The value of `false-positive-filtering-instructions` is the path of the file, so the rules themselves stay in the text file.